**A conversation about a repair assistant whose cache works only sometimes**

*Junior developer:* Our bicycle-repair assistant calls the Claude Messages API with `cache_control` set. Most turns read from the prompt cache, but some suddenly write everything again.

*Senior developer:* What happens on those turns?

*Junior:* Often the customer has just attached the first photo of the broken part.

*Senior:* That explains some of them. Whether images are present or absent anywhere in the prompt matters. Moving from none to some, or back again, invalidates the cache, and the API must create a new entry. Do you alter any request settings mid-conversation?

*Junior:* We switch `tool_choice` when we want a parts lookup, and we raise `output_config.effort` for difficult questions.

*Senior:* Changing `tool_choice` invalidates the cache too. Hold it steady, and keep the effort value and the thinking configuration consistent between calls as well.

*Junior:* A few misses have no photo and no setting change.

*Senior:* Then work through the basics. Are the cached sections identical from one call to the next? If you place explicit `cache_control` markers on blocks, are they still in the same locations? Did the customer pause longer than the cache lifetime, which is 5 minutes by default? And is the prefix long enough? There is a minimum token count, and it depends on your model and platform.

*Junior:* That is a lot to check by hand for each conversation.

*Senior:* Use cache diagnostics. With it, the API compares consecutive requests and tells you where the prompt prefix diverged, which takes care of many of those steps automatically.